# Troubleshooting Agent Skill evals

In an Agent Skill eval, each test case is run with and without the skill, and the outputs are graded against assertions (verifiable statements about the output). These problems can distort the results.

**The token count and duration for a run are missing.**
In Claude Code, `total_tokens` and `duration_ms` arrive in the task completion notification when a subagent task finishes, and they aren't persisted anywhere else. Write them to the run's `timing.json` the moment the notification appears.

**A correct output failed an assertion.**
The assertion may be brittle. "The output uses exactly the phrase 'Total Revenue: $X'" rejects any correct answer that uses other wording. An assertion that fails every time, even on good output, is too hard. Fix it for the next iteration.

**The grader can't reach a verdict.**
Either the assertion is too vague, as in "The output is good", or it is unverifiable because the output alone doesn't show whether it holds. Rewrite it before the next pass.

**An assertion passes no matter how good the skill is.**
It is too easy. Grading includes reviewing the assertions as well as the results, so note it and fix it.

**A thin output received a PASS.**
The grader gave the benefit of the doubt. A PASS needs concrete evidence. If the assertion is "includes a summary" and the "Summary" section holds a single vague sentence, the right grade is FAIL: there is a label without substance.

**The `stddev` values in `benchmark.json` tell you nothing.**
Standard deviation means something only when each eval has been run multiple times. With 2-3 test cases and single runs, look at the raw pass counts and the `delta` between configurations. The statistical measures become useful after the test set grows and each eval is repeated.